An owner who prefers Notion or Canva but has not connected it receives the visual HTML artifact instead, along with a statement that the missing connection is why. With the connector in place, a Notion page goes to a named destination without overwriting anything, and Canva yields a fresh, date-named Doc on every run with tables converted to lists. Preferences for docx or md produce a file with identical content. Anthropic's business-pulse skill, in the small-business plugin, sets these rules for its one-page business snapshot.